The Payhawk plugin for Claude, which brings spend management into Claude, has one stated prerequisite: an active Payhawk account. Users connect with their Payhawk login via OAuth. The Claude marketplace listing for the plugin notes that there are no API keys to manage when connecting in this way.